A team receiving $260 USD a month from three Standard seats and two Premium seats buys another Premium seat partway through a billing month. The higher Claude API credit of $360 USD comes the month after. This lag follows from how a Claude Team plan's credit is computed: every monthly amount, even the very first, counts the seats present when that billing month starts.